**MCP authorization is optional but often recommended**

MCP authorization, the OAuth 2.1 mechanism of the Model Context Protocol (version 2026-07-28), is optional for MCP servers. It is strongly recommended in five cases: the server works with user-specific data such as emails, documents or databases; you need to audit who performed which actions; the server grants access to its APIs that require user consent; you are building for enterprise environments with strict access controls; or you want to rate-limit or track usage per user.